**Q: We sell in several countries, and our team reports organic search and AI answers separately. I've been told that the Conductor server for Claude keeps those two apart and can compare markets. Is that right?**

Yes, on both counts. Conductor's listing in the Claude marketplace states that its MCP (Model Context Protocol) server differentiates between traditional SEO (search engine optimization) results and AI-generated responses, so the two kinds of result are treated as distinct. The listing also says that the server allows comparison across locations and languages, although it does not enumerate which ones. The data being compared consists of proprietary performance metrics on a brand's visibility, sentiment and rankings.